**Which files does `claude plugin test` pick up, and how does a script know something broke?**

Selection is by file name. `claude plugin test` runs the tests for a mod, a Claude Code plugin whose code registers event handlers, and it runs every file under the mod's directory whose name ends in `.test.ts` or `.test.tsx`. If a test you wrote never seems to execute, check that its file name ends in one of those two suffixes and that it sits under the directory you passed.

```bash
claude plugin test ./first-mod
```

When a test fails, the command exits with status 1, and a script can check that status to detect the failure. Leaving out the directory argument runs the tests under the current directory.